Samir's manufacturing company keeps an old PostgreSQL 12 server that several internal tools share. He points the new Claude Code sign-in server at it. Developers can work, yet the log contains a line saying the database is below a supported floor.

Claude apps gateway logs `Postgres <version> is below the supported floor` when the database runs a PostgreSQL version older than that gateway version supports. The gateway keeps running after it logs the line.

The standard fix is to upgrade the database. Samir has a second choice, because on PostgreSQL 11, 12, or 13 he can upgrade the gateway instead, so that the deployment meets the gateway's PostgreSQL requirement. That lets him leave the shared server on version 12. For versions other than those three, upgrading the database is the fix.